**One mechanism for OAuth, credentials and payments in MCP**

Third-party OAuth flows are only one interaction that must bypass an MCP client; collecting sensitive credentials and handling payments are others. A capability built only for external OAuth authorization was weighed during the design and set aside, because a broader mechanism could serve multiple use cases. The mechanism chosen was URL mode elicitation, in which the user completes the interaction at a URL in the browser. It was defined for the Model Context Protocol in SEP-1036 (created 2025-07-22, Final status). The current specification holds the authoritative requirements.